A newly hired patent paralegal has an engineer's write-up of a new idea on her desk and wants a quick first look before anyone has told the tool anything about the company. In Anthropic's claude-for-legal repository, the `/ip-legal:invention-intake` skill is built to refuse that shortcut. It tells Claude to open the practice profile before it reads the invention disclosure. The profile is at:

```
~/.claude/plugins/config/claude-for-legal/ip-legal/CLAUDE.md
```

If that file is missing or still contains placeholders, Claude is to stop and run the setup interview:

```
/ip-legal:cold-start-interview
```

The order matters because the profile records the company's filing strategy, technology areas, budget posture and approval chain, and those shape the screen's recommendation. The paralegal completes the interview first, then brings the write-up back for screening.